To find cases where the Claude Code sandbox's network proxy refused a connection or request, filter the OpenTelemetry `claude_code.safety_event` records for a `sandbox_violation_count` that exists and isn't the string `"0"`. That filter works whatever the event's `category` is. Two categories are dedicated to calls that ran and met such a refusal: `"sandbox_other"` when none of the refused targets reads as a host name or IP address, and `"sandbox_network"` otherwise. This applies to data from v2.1.307 through v2.1.311, the only versions that send safety events.